On-call engineers at a bike-share company keep asking what Claude traffic their rider-support bot is allowed. One of them decides to write a short Python command that prints the answer.

The Rate Limits API lists an organization's limits. It is part of the Admin API, so the Admin API key goes in `ANTHROPIC_API_KEY`, the variable that both the SDK's default client and the CLI read.

```python
import anthropic

client = anthropic.Anthropic()

for entry in client.organization.rate_limits.list():
    models = f" ({', '.join(entry.models)})" if entry.models else ""
    print(f"{entry.group.type}{models}")
    for limit in entry.limits:
        print(f"  {limit.type}: {limit.value}")
```

The loop fetches further pages automatically. Each entry is a rate limit group, and `entry.group.type` says what kind. The `if entry.models` check matters because `models` is null for groups that aren't model groups, such as the Message Batches API group. The inner loop prints each limiter and its configured value.